**Cross-session messaging in Claude Code**

Cross-session messaging is the Claude Code feature through which Claude delivers a message from one of your sessions to another. To pass a finding along, ask Claude in the first session to send it, and Claude handles the delivery. For example, one session can warn another that a change it made breaks what the other is building on.